A PostgreSQL database is provisioned and empty, waiting for an apiary-inspection agent's data. The developer asks which database settings actually point a self-hosted Claude Managed Agents server at it.

Two do. `store.backend` (`CMA_STORE__BACKEND`) selects where data is kept; it defaults to `memory`, which a restart erases, so it must become `postgres`:

```yaml
store:
  backend: postgres
```

`store.database_url` (`CMA_STORE__DATABASE_URL`) holds the PostgreSQL connection string. It has no default and is required once the backend is `postgres`.

The remaining database settings, covering the pool, event polling, migrations, and encryption, apply only with `postgres`, so tuning them makes sense only after the switch. The switch brings two further requirements: `server.api_key`, unless `auth.refuse_server_api_key` is `true`, and `CMA_STORE__CREDENTIALS_ENCRYPTION_KEY`, unless `store.allow_unencrypted_credentials` is `true`. Some deployments need the encryption key regardless.